**I'm building a maintenance calendar for self-hosted Claude Managed Agents on Kubernetes. How many days does the dispatcher's certificate get, and what's the procedure when the date comes up?**

The certificate is valid for 825 days, and you need to renew it before it expires. The dispatcher is the component in the `cma` namespace that polls the server for work and gives each session its own sandbox pod.

Renewal reuses a step from the install, the one titled "Create the sandboxes' namespace and certificate." Repeat that step's `openssl` command and the two `kubectl` commands that follow it. Then restart the dispatcher:

```bash
kubectl -n cma rollout restart deployment/cma-dispatcher
```

Give the environment key its own calendar entry. It's valid for 365 days and has a different renewal procedure.